`BetaClearToolUses20250919EditParam` and `BetaClearThinking20251015EditParam` are context-editing types in the Anthropic Go SDK for the Claude API. Both need the beta `context-management-2025-06-27`, which is also available as the constant `anthropic.AnthropicBetaContextManagement2025_06_27`. The beta `compact-2026-01-12` belongs to compaction and is not the one for these two edits.

```go
// on anthropic.BetaMessageNewParams
Betas: []anthropic.AnthropicBeta{"context-management-2025-06-27"},
```